Scribe MCP, which connects Scribe's guides, mapped workflows and work optimization insights to Claude, has an availability condition. Its Claude marketplace listing states that it is "Available to Scribe customers on Optimize, or Capture (Enterprise Grid / Global)." For Capture, the listing names Enterprise Grid / Global in parentheses as the qualifier.